**After I've built the AWS client, are the method names different? Do I have to learn a second API for Claude Platform on AWS?**

There is no second API to learn. Once constructed, a Claude Platform on AWS client is used exactly like the first-party `Anthropic()` client. Calls such as `client.messages.create(...)` and the beta `client.beta.sessions.*` methods keep their names, and model IDs stay bare, with no provider prefix. In Python:

```python
from anthropic import AnthropicAWS

client = AnthropicAWS()  # instead of Anthropic()
client.messages.create(
    model="claude-opus-5-6",
    max_tokens=1024,
    messages=[{"role": "user", "content": "Write a haiku about rain."}],
)
```

The setup is what differs: a different client class, plus a required region and workspace ID, here read from `AWS_REGION` and `ANTHROPIC_AWS_WORKSPACE_ID`. Anthropic operates the service with same-day API parity, apart from some per-feature exceptions.